# Troubleshooting a Wrong Bootstrap Address in Claude Desktop (Claude for Government)

The bootstrap address is the value of the `bootstrapUrl` setting, which tells Claude Desktop where to reach Claude for Government. On a machine configured by hand, it is entered in the **Bootstrap config URL** field. A correct value looks like this:

```text
https://<claude-for-government-host>/gateway-api/user/bootstrap
```

**Sign-in does not work through the agency's own domain.** Check whether the host is an alias that the agency created, such as a DNS record, a redirect, or a reverse proxy forwarding to Claude for Government. Such aliases cannot serve as the bootstrap address. The app takes sign-in addresses only on the host named in `bootstrapUrl`, while Claude for Government answers sign-in only on the host that was provided to the agency. Replace the alias with the provided host, unchanged.

**Only the host was entered.** The app uses the address exactly as typed, so add the complete path `/gateway-api/user/bootstrap`.

**Nobody is sure which host is correct.** It is the same domain name used to access Claude for Government. Your Anthropic representative can confirm it.

**The Gateway base URL is on some other host.** After sign-in, the **Apply settings from your organization?** window shows this address, which the app would use for model inference. When it is not on your Claude for Government host, do not click **Allow**. Reopen the configuration window from the **Developer** menu, fix **Bootstrap config URL** under **Source**, click **Apply Changes**, and click **Save & Restart** to relaunch with the corrected address.

**The Developer menu is missing.** Turn developer mode on again with **Help** > **Troubleshooting** > **Enable Developer Mode**. On Windows, open the ☰ application menu on the sign-in screen to find **Help**. The menu returns once the app relaunches.